# Review: a request asking Claude to create a skill

A colleague wants Claude to build a Claude Skill, a packaged approach that Claude applies automatically (Skills need Code execution and file creation turned on). This is their draft:

```
Create a skill for my weekly team update. Keep it organized and professional, and make it high quality.
```

**Comment 1: no format.** "Organized" gives Claude nothing definite to fill in. State the exact shape, such as three sections named wins, blockers and priorities, with a limit of three bullets each.

**Comment 2: no tone.** "Professional" doesn't say who reads the update. Name the reader and the style, for instance direct and factual writing that a manager can skim.

**Comment 3: no example.** "High quality" only describes a standard. Pasting one real update you were happy with communicates the bar better than any such description.

The revised request still fits in one message:

```
Create a skill for my weekly team update. The format: three sections, wins, blockers, and priorities, each with at most three bullets. The tone: direct and factual, written for my manager to skim. Here's an example of an update that worked well: [paste one you were happy with].
```

For another task, swap in your own details.

**Follow-up.** The pasted example later serves as the yardstick. Set the skill's output beside it and compare structure and register, meaning the level and style of the language. Whatever you would still correct by hand points to a line to sharpen in the skill.